Under `always_ask` and `always_allow`, the `evaluation` object on a Claude Managed Agents tool-use event contains only the policy's type. Each form goes with one top-level `evaluated_permission` value:

| `evaluation` | Top-level value | Meaning |
|---|---|---|
| `{"type": "always_allow"}` | `"allow"` | The call ran. |
| `{"type": "always_ask"}` | `"ask"` | The call is paused for your approval. |

On an `agent.custom_tool_use` event, `"allow"` is an exception: it means that the call is your application's to run, not that it ran.